An office manager's purchasing agent, built on `claude-sonnet-5-5`, asks a person to approve browser actions. Its developer wants clicks to begin while Claude's reply is still arriving, but worries that approvals would be skipped or that steps would race each other.

Early start in the tool runner of Anthropic's Python and TypeScript SDKs addresses this for the beta browser and computer toolsets. She enables it with `stream=True` and `run_tools_eagerly=True` (TypeScript: `stream: true`, `runToolsEagerly: true`). It changes when a call can start, not how the toolset runs it.

The SDK still calls the URL policy, the file policy and `confirm`, her approval callback, before a call runs. `confirm` can now be called while the response is still streaming, so her approval screen must allow for that. Calls still run one at a time, in the order Claude wrote them. A failed call still stops that toolset's later calls in the turn.